**Q: Our services use several Claude API keys and I've lost track of which workspace each call lands in. Is there a way to tell from the response?**

Read the `anthropic-workspace-id` response header, which the Claude API has included since August 11, 2026. Its value is the ID of the workspace that the request's credential resolved to, and that ID starts with the prefix `wrkspc_`.

The header works whether the request was authenticated with an API key or an access token. It also covers your organization's default workspace, so a request that resolves there reports that workspace's ID as well. Logging the header in each service gives you a record of which workspace stood behind each response.